**The `secret` field of `BetaSelfHostedWork`**

`secret` is a string-or-null field on `BetaSelfHostedWork`, the Claude API's beta object for a unit of work in a self-hosted environment. It carries the credential payload that the environment worker uses to execute that work item. The field may be populated when polling for work. On all other retrieval paths its value is null.